**Running `/claude-api` to update prompts**

The `/claude-api` command, typed in Claude Code, can revise an application's prompts for Claude Opus 5.6. The instruction names the target model, `claude-opus-5-6`, and gives the URL of the model's prompting guide:

```text
/claude-api update my prompts for claude-opus-5-6 using https://platform.claude.com/docs/en/build-with-claude/prompt-engineering/prompting-claude-opus-5-6. Only fix behavior that I confirm.
```

The closing sentence asks Claude Code to limit its edits to behaviors the developer confirms. That matches the recommended approach of keeping Claude Opus 5.5 prompts and changing them only for observed behavior.